**Q: My manager asked me to summarize how Anthropic evaluated Claude Sonnet 5 before releasing it. I found a page with the app's system prompt. Is that the document I should cite?**

No, you want the system card, which is a different document with a similar name. The Claude Sonnet 5 system card covers two things: the safety evaluations for the model and the deployment decisions made about it. Anthropic hosts it on its main website:

https://www.anthropic.com/claude-sonnet-5-system-card

The system prompt page that you found serves another purpose. It shows the prompt that Claude Sonnet 5 runs with on claude.ai and the Claude apps. For a summary of safety testing and deployment decisions, cite the system card, and note that this card is specific to Claude Sonnet 5.